Ben runs a potluck sign-up list that renders in Claude as an MCP App. He wrote the JSON Schema for his `add_item` app tool by hand, and he worries about a call that arrives with a missing or non-text item name.

App tools let Claude change what an open MCP App shows. With the MCP Apps SDK handlers, `oncalltool` runs each call, and the handlers don't validate arguments. Ben's TypeScript therefore checks the tool name and argument type, explains the correct call if either is wrong, and otherwise updates the view, which is the rendered UI:

```ts
app.oncalltool = async ({ name, arguments: args }) => {
  if (name !== "add_item" || typeof args?.name !== "string") {
    return {
      content: [
        { type: "text", text: "Nothing was added. Call add_item with the item's name as a string." }
      ]
    };
  }
  const item = document.createElement("li");
  item.textContent = args.name;
  document.querySelector("#items")?.append(item);
  return { content: [{ type: "text", text: "Added " + args.name + "." }] };
};
```

His HTML needs `<ul id="items"></ul>`, `onlisttools` supplies the definition, and the `App` constructor takes `{ tools: { listChanged: true } }` as its second argument. App tools aren't available in every organization or conversation.